A Claude design system, which captures a brand's colors, typography, components, and layout patterns, needs at least one source before it can be created. Three kinds qualify: a codebase that contains a design system or component library, a slide deck or document that reflects the visual identity, or brand guideline assets such as logos, color palettes, and typography specs. A single source is enough to begin, and additional ones give Claude more to work with. Design systems are in beta on Pro, Max, Team, and Enterprise plans.